**Q: Claude Desktop keeps telling a user that our policy isn't applied in their WSL distro. What do I change?**

Claude Code managed settings are replacing your Claude Desktop policy in that distribution. Set the key `parentSettingsBehavior` to `"merge"` in the Claude Code managed settings that the distribution uses:

```json
{
  "parentSettingsBehavior": "merge"
}
```

Add the key alongside the settings already there. The place matters: it belongs in the managed settings that this WSL distribution uses, and the message identifies the distribution as `wsl:<distribution>`. Afterward, have the user start a new Code session in WSL to check the fix. Claude Desktop 18.19841.0 or later runs its policy check each time Claude Code starts there.